**Design note: candidate tiers for a repository coding agent on Claude Platform**

The team wants three configurations to evaluate, spanning low to high spend. The starting numbers are from Anthropic's internal agentic-coding benchmark, with cost per attempt. Effort (`low`, `medium`, `high`) is the setting that trades cost for intelligence within a model.

**Low-cost tier.** Claude Sonnet 5.5 at `medium` scored 62.7% for $0.16 USD. Its default `high` setting scored about 15 points more, and `medium` costs about 48% of that setting, so both are on the test list.

**Middle tier.** Claude Opus 5.5 at its default `medium` cost under two thirds as much per attempt as Claude Fable 5.2 at `medium`; the Fable 5.2 side of that ratio is a single run. Claude Fable 5.2 at `low` is the other candidate, at 88.9% for $1.05 USD.

**High-accuracy tier.** Claude Fable 5.2 at `high`, which is its default on the Messages API, scored 93.5% for $5.39 USD. For reference, the released Claude Fable 5.1 alone at its default `high` scored 85.7%, or 317 of 370 tasks. All of these Fable results used one attempt per task.

**Considered and deferred: an advisor.** A Claude Opus 5.5 executor (the model doing the work) could consult Claude Fable 5.1 as an advisor during each task. That design adds latency, because it places about one or two more frontier-model calls on each task's critical path. With the executor at `high`, the pairing scored 90.1% at $2.92 USD per attempt. The single-model tiers are to be tested first.